A security engineer locked down external tool servers for Claude Code by allowing only an approved list and leaving that list empty. Testing a local Cowork task in Claude Desktop, he finds that a plugin's tools are gone while connectors still work.

This is the expected result of the Claude Code managed setting `allowManagedMcpServersOnly` with an empty `allowedMcpServers`. Cowork (local mode) runs Claude Code on the member's computer, so the setting applies to it, but only to some tools. MCP (Model Context Protocol) servers that plugins provide are blocked. Connectors and Cowork's built-in tools are outside the key's reach, so he can't rely on it to limit them.

The setting must be in the computer's `managed-settings.json` file or a Claude Code device management policy. It stops applying to Cowork if the Claude Desktop policy sets `requireCoworkFullVmSandbox` to `true`.